**Team memo: one Files API convention across eight SDK languages**

To everyone who maintains a client for the Claude Files API, the service that stores an upload once and returns a `file_id` for later requests:

Each Anthropic SDK exposes the Files API twice. Ordinary work goes through the stable namespace, and Files features still in beta go through the beta namespace. Find your row before you touch any Files code.

| SDK | Everyday calls | Beta features | Where beta names go | Release that changed the beta namespace |
| --- | --- | --- | --- | --- |
| Python | `client.files` | `client.beta.files` | `betas` | 1.2.0 |
| TypeScript | `client.files` | `client.beta.files` | `betas` | 0.122.0 |
| Ruby | `client.files` | `client.beta.files` | `betas` | 1.67.0 |
| PHP | `$client->files` | `$client->beta->files` (classes in `Anthropic\Beta`) | `betas` | 0.45.0 |
| C# | `client.Files` | `client.Beta.Files` | `Betas` | 12.44.0 |
| Go | `client.Files` | `client.Beta.Files` | `Betas` | 1.68.0 |
| Java | `client.files()` | `client.beta().files()` | `.addBeta()` | 2.59.0 |
| Rust | `client.files()` | `client.beta().files()` | `.add_beta()` | 0.1.0 (first release) |

From the release in the last column onward, two things differ. The beta namespace stops sending the old `files-api-2025-04-14` header, and its responses have the stable shapes, carried by types whose names start with `Beta`.

Releases before that point type the beta namespace to match what `files-api-2025-04-14` returns. A service that relies on those older types should remain on such a release until its code has been moved off them.

Reach for the beta namespace when a feature requires it, and name that feature's beta in the place the fourth column shows. One case is `scope_id`, which, under a Managed Agents beta header, narrows a file list to the files of a single session.